Giving an agent secure access to AWS by way of MCP is the stated purpose of one of the plugin listings in the Claude marketplace. The server behind that listing is described as managed, and agents reach AWS through it. Its full name is the AWS MCP Server, and the marketplace page carries the title "AWS MCP".